`hold_key` is an action in the browser toolset of the Claude API's beta Messages endpoint, and its input type is `BetaBrowserHoldKeyInput`. It presses a key or a key chord (a key combined with modifiers), keeps it down for a duration, and then releases it. Keys are named exactly as they are for the browser `key` action, and chords use the same "+" syntax, so a combination such as "ctrl+a" is written the same way in both actions.